**Review comments on a pilot plan for the unified Claude model router**

The plan under review comes from an Enterprise plan organization trialing Auto, the beta model router in the new unified Claude experience. It reads: "Enable Auto, ask ten volunteers to try it, compare results, and send Anthropic our impressions."

**Comment 1: add an admin-only stage.** Admins can test before any member is affected by choosing "Owners and Admins only." Choosing "Default for specific roles" and selecting Owners, Admins, or both serves the same purpose.

**Comment 2: say how the ten volunteers are scoped.** A smaller rollout runs through a custom role. If the organization has no custom role, create one and add the volunteers first, then turn Auto on for it.

**Comment 3: include a launch-day check.** Should a volunteer report that "auto" is absent from the model picker, verify that Efficient mode is off, look under Organization settings > Members to confirm they hold a "Custom" role, and have them reload Claude.

**Comment 4: define "compare results."** The "Auto model" page in Analytics, which some organizations don't have, supplies the measures. Adoption gives weekly shares of members and chats on Auto. Model mix sets the shares on Opus, Sonnet, Haiku, and other models against the 30 days before Auto and separates Auto's picks from members' picks. Cost tracks usage and spend per member since activation. Member feedback summarizes an optional survey, which admins need to send to the volunteers.

**Comment 5: name the feedback channel.** Impressions go to Anthropic through the box at the bottom of that Analytics page, labeled "How is Auto working for your organization?"